**I'm trying out the corporate-legal plugin from claude-for-legal, and every citation comes back marked `[verify]`. Did I break something?**

Nothing is broken. That is how Anthropic's Corporate Counsel Plugin (`corporate-legal`) behaves when no research tool is connected: every citation is tagged `[verify]`, and the reviewer note above each deliverable records that the sources weren't verified. The plugin's README puts its advice in bold: "Connect a research tool first — the citation guardrails depend on it." The research tool it names is CourtListener. The skills work either way, so you can keep going without one, but the checking stays with you, and connecting the tool just shifts verification work off your plate. With or without it, every output remains a draft for attorney review, not a legal conclusion.